**Q: Our team builds on Dataverse and I'm tired of bouncing between tools. How much of a project could I do just by talking to an agent with the Microsoft Dataverse plugin?**

According to its listing in the Claude plugin marketplace, the Microsoft Dataverse plugin is meant to carry you from initial setup to production deployment entirely through natural language. The listing says you can build tables and forms, import or generate data, query and analyze records, deploy solutions across environments, and manage your tenant this way. It also addresses your complaint directly, stating that the work happens "without the need to toggle between multiple tools and skills." These are the listing's own claims about what the plugin enables for coding agents.